`git.allowed_hostnames`, the list of permitted Git hosts on a self-hosted Claude Managed Agents server, determines which repository URLs are rejected. A URL on a host that the list omits gets a `400` response. The accompanying error message says that the URL must be on `github.com`, and it uses that wording even when the operator has listed other hosts in the setting.